# The tres-report-create skill in the TRES Finance plugin

The TRES Finance plugin brings blockchain accounting workflows to Claude Code and is listed in the anthropics/claude-plugins-community repository. One of its skills, tres-report-create, produces any TRES Finance report from start to finish. It works through the tres-mcp MCP server, sending GraphQL queries to the BFF, the TRES service that receives those queries. What the user gets at the end is a presigned download `link`, and the skill can also download and analyze the file afterwards.

Any request to create a report activates the skill. Phrases such as "create a report", "generate a report", "export", "run a report" and "give me a CSV/XLSX of" all qualify. If it is unclear which report the user needs, the skill tells Claude to consult the tres-report-advisor skill first and come back to generate the report.

The workflow has these steps:

- **Step 0:** clarify the report type, date range and currency.
- **Step 1:** trigger the export with the MCP `execute` tool.
- **Step 1b:** if the report is not in the skill's tables, derive it from the schema.
- **Step 1c:** verify that a report row was created, polling by exact name, to catch silent failures.
- **Step 2:** poll the report query until status == DONE.
- **Step 3 (optional):** download and analyze the file.

Steps 1c and 2 exist because exports generate asynchronously in the background. An HTTP 200 response carrying `totalCount` proves only that the query ran. Whether a report exists is a separate question, answered in Step 1c, and whether its file is ready is a third question, answered by polling in Step 2.